Sending a request as developer-paid, with `bill_to` set to `self` in `billing_policy` or with no `billing_policy` in the body, is the way to serve calls that no customer can be charged for. That need arises when the Claude API endpoint can't bill a customer, as with Message Batches, or when the customer's organization isn't eligible, as with one that has only a Claude subscription and no API access of its own. Both limits apply to the Linked billing beta.